**I'm an Owner on our Claude Enterprise plan. How do I actually add instructions for the whole org, and why might nothing change right after I save?**

Owners and Primary Owners on Claude Team and Enterprise plans set organization instructions, the custom instructions Claude follows for everyone in chat, Claude Cowork, and Claude Code, like this:

1. Find the Organization instructions section.
2. Enter your instructions in the text area, staying within the 3,000-character maximum.
3. Click "Save changes."

Seeing no difference immediately doesn't mean the save failed. Changes may take up to an hour to take effect across Claude products, so allow that much time before deciding the instructions aren't being followed. The setup requires at least an Owner role.